**Q: What does the portfolio-monitoring skill in Anthropic's financial-services repo actually do?**

It tracks and analyzes how a portfolio company is performing against plan. The skill belongs to the valuation-reviewer agent plugin in Anthropic's GitHub repository anthropics/financial-services, at `plugins/agent-plugins/valuation-reviewer/skills/portfolio-monitoring/SKILL.md`. Its description lists four jobs: it ingests monthly or quarterly financial packages, extracts key performance indicators (KPIs), flags variances to budget, and produces summary dashboards. The repository's README states that its agents draft analyst work product for review by a qualified professional and do not make investment recommendations, so the dashboards and flags are staged for human sign-off.